Automatic compaction in Claude Code's plan mode switched to the model answering the user in version 2.1.326, released November 16, 2026. With `opusplan`, for example, when Opus was the model answering, Opus also carried out the compaction. The release warned that automatic compaction in plan mode could cost more as a result of this change.